**Claude loses its earlier reasoning halfway through our agent runs. What evidence do I collect, and is the fix always just "stop editing history"?**

Preserved thinking on the Claude API needs the conversation before each replayed `thinking` block to be unchanged; an edit is a prefix break. Three signals identify the cause. The `pattern` word and its `kind` appear in both the API's diagnosis header and the `prefix_diff.py` script. The script's attribution line shows what differs between two requests. Its `--scan` option reports a heuristic lead to the responsible code.

Most fixes make requests append-only: replay what you sent and add new material at the end. Client-side truncation and compaction are the exception. Without the `compact-2026-09-04` beta, no client-side form of them keeps the retained turns' thinking.